At a regional insurer, an operations manager watches applications pile up while staff review each risk by hand, and she keeps finding errors in the data they work from. She asks whether any large insurer has improved both speed and accuracy with AI. Anthropic's guide "Claude for the financial industry" offers AIG as a case. AIG is using Claude inside underwriting, the work of reviewing a risk before insuring it. According to the guide, review timelines were compressed by more than 5x in early rollouts, and data accuracy rose from 75% to over 90%. When she brings these numbers to her director, she should keep the condition attached: the more-than-5x figure describes early rollouts at AIG, and both figures are as Anthropic's guide reports them.